**We pass a large style guide to Claude as a plain string system prompt in Java. Can I mark that string as cacheable?**

Not through `.system(String)`. That overload in the Claude Java SDK has no way to carry cache control, the marker that flags content for prompt caching. To attach the marker to a system prompt, send the prompt as a list of `TextBlockParam` objects through `.systemOfTextBlockParams(...)` and set `.cacheControl(...)` on the block:

```java
.systemOfTextBlockParams(List.of(
    TextBlockParam.builder()
        .text(styleGuide)
        .cacheControl(CacheControlEphemeral.builder().build())
        .build()))
```

The style guide text stays the same, and only its wrapper changes. `TextBlockParam` and `CacheControlEphemeral` both come from `com.anthropic.models.messages`. Afterwards, confirm hits with `response.usage().cacheReadInputTokens()`.